Samuel handles budgeting for a small engineering firm. One of its Claude Managed Agents sessions had several threads working at the same time, and he wonders whether that overlap multiplies the time the session's runtime is priced on.

It does not. In the beta API, the session usage snapshot (`BetaManagedAgentsSessionUsageSnapshot`, a point-in-time view of cumulative usage) has an optional `active_seconds` field. It is the cumulative time in seconds during which the session had at least one thread in running status. Overlapping activity from concurrent threads is counted once, so two threads running side by side for the same 30 seconds add 30 seconds, not 60. Time with no thread in running status is not part of the figure.

This is the duration the session's runtime cost is priced on, so Samuel reads `active_seconds`, a number in double format, for his runtime estimates.